Claude Code v2.1.290 is the first version that can recover from the API error `400 Request rejected as unprocessable by the model (too many or oversized images, or unsupported parameters)` by trimming the request. From that version on, Claude Code can remove older images and documents from the refused request and send it again. Earlier versions could hit the error on every turn in a session with hundreds of images. If the message persists anyway, press Esc twice to step back past the attachments, or run `/clear`.